Blocking `git push` for a Claude Code subagent while leaving it the Bash tool can't be done with the subagent's `disallowedTools` field, since `Bash(git push *)` placed there strips Bash entirely. The same text works as a deny rule in settings, where it is matched against the command text that Claude writes and covers the main conversation as well as subagents. The place for that rule is `permissions.deny`.